Existing permissions and security controls are respected when SharePoint, OneDrive, Outlook, and Teams are brought into Claude, the marketplace listing states, and the stated aim is for Microsoft's suite to work as a native part of Claude workflows. The listing that makes this claim is the one for the Microsoft 365 plugin for Claude.